**`mcp__github__list_issues`**

`mcp__github__list_issues` is the tool name that permits a Claude Agent SDK agent to list repository issues through a GitHub Model Context Protocol (MCP) server, provided that the server is configured under the name `github`. MCP is the open standard that connects agents to external tools. The name goes in `allowedTools` in TypeScript or in `allowed_tools` in Python.

```typescript
allowedTools: ["mcp__github__list_issues"]
```

```python
allowed_tools=["mcp__github__list_issues"]
```